A technical writer reviewing an agent exercise wants to read the run logs, the old tools and the skill definitions, but she does not know the folder layout.

In the StockPilot workshop (anthropics/cwc-workshops, `agent-decomposition`), the files are here:

- Transcripts are in `evals/reports/<timestamp>/<agent>.json`.
- Baseline numbers for slow tasks are in `evals/baseline_starter.json`.
- The 12 legacy tools are in `agents/sandbox_tools.py`, which is uploaded as `tools.py`.
- The before-agent, which runs locally, keeps its own copy of those tools in `agents/before/tools.py`.
- The 5 skills are defined in `.claude/skills/*/SKILL.md`.
- Helpers for Claude Managed Agents (CMA) are in `agents/cma.py`.

The legacy tools therefore exist in two places, one uploaded and one local. For the tool → skill → subagent decision framework, she should open README.md at "The decision framework."